**Repeating the same worker instructions in Claude Code**

If you notice that you keep asking Claude Code to start the same kind of worker, with the same instructions each time, that repetition is the signal to save the worker as a definition. The saved worker can carry a custom prompt, a restricted set of tools, a permission mode, hooks, and skills. Claude Code calls this a custom subagent: a specialized AI assistant that you create yourself, beyond the subagents that come built in.